Freeing the lead agent from forced waits does not make every run of a Claude Fable 5.1 coding agent faster. The lead agent, which delegates work to subagents, is allowed to continue while they run, yet Claude Fable 5.1 still often waits for them. The reduction in average time to completion on coding tasks is produced by those runs in which the model carries on with other work.